`worktree.baseRef` is a Claude Code setting introduced in version 2.1.133. It takes `fresh` or `head` and chooses the starting point for new git worktrees made by `--worktree`, by `EnterWorktree`, and for agent isolation. With `fresh` they branch from `origin/<default>`; with `head` they branch from local `HEAD`. The default is `fresh`, which moved `EnterWorktree`'s base back to `origin/<default>` after it had been local `HEAD` since 2.1.128. Keeping unpushed commits in new worktrees requires this value:

```
worktree.baseRef: "head"
```